A hotel chain's guest-messaging bot answers questions at 60 properties, and the engineering lead has drafted a 3 a.m. maintenance window to move every hotel from the direct Anthropic account to AWS in one jump.

The window isn't needed. A new Claude Platform on AWS organization is independent of the existing Anthropic organization, and both can serve traffic in parallel. The lead can point five properties at the new organization, watch them, add more, and continue until all traffic has moved. No hard cutover is required, and the schedule is the team's own.

Finance should expect separate billing during the overlap. The existing organization keeps its current billing for the hotels still using it, while traffic on Claude Platform on AWS is billed through AWS Marketplace.